Yusuf develops on a Windows machine with Hyper-V. He has found no security rule or sandbox policy that blocks local listeners, yet Claude Code reports `No available ports for OAuth redirect` whenever he signs in to a remote MCP server. His installed version is older than v2.1.268.

The version can explain it. Claude Code starts a local listener to receive the OAuth sign-in callback. Before v2.1.268, it didn't fall back to an operating-system-assigned port, so the message also appeared when only its self-picked ports couldn't be bound. That can happen on Windows hosts where Hyper-V reserves port ranges covering the ports Claude Code picks from. Moving to v2.1.268 or later gives Yusuf the fallback. If the message still appears there, something is preventing Claude Code from listening on `127.0.0.1`, such as security software or a sandbox policy.